Seven enums and constants count as key for the Zoom Probe SDK in the partner-built Zoom plugin for Claude (anthropics/knowledge-work-plugins on GitHub). By suffix, two are types (`RENDERER_TYPE` and `PROTOCOL_TYPE`), two are quality levels (`NETWORK_QUALITY_LEVEL` and `BANDWIDTH_QUALITY_LEVEL`), two are indexes (`SUPPORTED_FEATURE_INDEX` and `BASIC_INFO_ATTR_INDEX`), and one is `ERR_CODE`. The file that names all seven is the Probe SDK reference map, inside the plugin's probe-sdk skill.